Reporting Claude Code spending per model takes a model name, a cost estimate and token counts, and the Claude API's beta usage report (`GET /v1/organizations/usage_report/claude_code`) groups the three in one object. Below, `claude-sonnet-5-5` is named under `model`, its 42-cent estimate is under `estimated_cost`, and its usage is under `tokens`. Objects of this shape are the entries of a record's `model_breakdown` array.

```json
{"estimated_cost": {"amount": 42, "currency": "USD"}, "model": "claude-sonnet-5-5", "tokens": {"cache_creation": 890, "cache_read": 3420, "input": 23100, "output": 5680}}
```